**Can session creation carry the prompt too?**

*My batch script kicks off lots of jobs on a self-hosted Claude Managed Agents server. I'd love to hand over the task at creation time in Python and move on.*

Use the `initial_events` parameter of `client.beta.sessions.create`. It takes a list of events, and a `user.message` event there becomes the session's first message, sent in the same request that creates the session:

```python
import os

from anthropic import Anthropic

client = Anthropic()

session = client.beta.sessions.create(
    agent=os.environ["AGENT_ID"],
    environment_id=os.environ["ENVIRONMENT_ID"],
    initial_events=[
        {
            "type": "user.message",
            "content": [
                {"type": "text", "text": "List the files in the working directory."}
            ],
        },
    ],
)
print(session.id)
```

The agent starts work at once, with no further call from you. Save the returned `sesn_` ID if you want to watch the session or send it more messages. The client finds your server through `ANTHROPIC_BASE_URL` and `ANTHROPIC_API_KEY`.